**Definition of done in Claude Tag**

Claude Tag is Claude working in Slack, where each task runs in its own thread. Opening a thread takes one sentence, but closing it takes the requester's attention, because someone has to read the output, decide whether it is right and reply. A definition of done is the end condition written into the task. When a task has none, Claude has no basis for declaring the thread finished, and the requester has to keep checking it.

The kind of end condition decides who closes the thread:

| End condition | Who closes it | Example |
| :- | :- | :- |
| An objective check passes | Claude, on its own | "Done when CI is green" |
| You approve a prepared result | You, with one click | "Draft the status memo and post it here for approval" |
| You choose between options | You, with one word | "Research approaches A and B and recommend one" |
| No verifiable condition exists | No one | Reframe it as a question instead of a task |

The last row describes a request that was never a closable task. Since nothing can confirm that it is finished, it should be put to Claude as a question.

The first row carries a requirement: Claude has to be able to observe the condition. "Done when CI is green" works only if Claude has access to CI. A Slack channel reaches outside systems through its connections, the tools that an admin linked to it, such as GitHub or Drive. When the proof sits in a system that the channel isn't connected to, rewrite the condition so that you close the thread yourself.